**Q: I assumed the main Claude Code session in `/math-proof:siege` reads each worker's answer to judge whether it's finished. Is that how it works?**

It isn't. In the math-proof plugin's `/math-proof:siege` skill, the `answers` command of the bookkeeping script makes that decision, so the orchestrating session never has to read the answer files. The command prints one line per query, where `{Q}` is the query file's stem: "{Q}: answered", "{Q}: partial" or "{Q}: no answer". A query counts as answered when `{Q}.answer.md` in the run directory ends with that query's end line, which each worker is told to write last:

```
=== END OF ANSWER {Q} ===
```

After the per-query lines comes a "TOTAL (n queries): …" line giving the three counts.